The `BotConfig` struct in the Zoom plugin's Meeting SDK Bot (Linux) guide sets two default timeouts and one polling interval for a Zoom meeting bot. SDK authentication times out after 10 seconds, and a single join attempt times out after 30 seconds. If a webhook is unavailable, the bot polls the meeting schedule every 30 seconds.

```cpp
int schedule_poll_interval_ms = 30000;
int auth_timeout_ms = 10000;
int join_timeout_ms = 30000;
```